**My understanding was that Anthropic staff browse API conversations for general product research and Access Transparency simply logs it. Correct?**

No. When Access Transparency is enabled for your organization, Anthropic personnel access your content for two purposes only: safety review and incident response. General product research is neither of those. Human access also occurs only under a published reason code, meaning one of the reasons for access that Anthropic has made public. The logging part of your understanding is right: each human view of covered content, such as prompts and responses sent through the Claude Messages API, is written as an `anthropic_access` activity in your Compliance API Activity Feed. Access Transparency is available to eligible customers.